Telling refusals apart means reading a code. A target resolving only to addresses the proxy may not dial gives 403 `address_not_allowed`. A missing or timed-out decider (the external process approving requests) gives 503 `decider_unavailable`, while an actual denial gives `decider` with whatever status the decider chose. A CONNECT or request for a host outside the decider's lists gives 403 `host_not_allowed`, as does a parent proxy's `403 unlisted` answer. Each code arrives in `X-Deny-Reason`, which srt-proxy from Anthropic's Sandbox Runtime adds, in proxy-only mode, to all refusals it answers itself.